Some Claude models answer without thinking unless the request asks for it, although in the Messages API adaptive thinking (Claude choosing per request whether and how much to reason) is generally on by default. To switch it on for such a model, the request carries an `adaptive` type. To switch it off, the request carries a `disabled` type, which not every model accepts. Both values go in the `thinking` parameter, written here as alternative Python SDK arguments:

```python
thinking={"type": "adaptive"}  # on, where thinking is off by default
thinking={"type": "disabled"}  # off, on models that accept this value
```